Invisible anatomy in an explorer that Claude built can be prevented in the prompt. Tell Claude to use JavaScript to remove the `visibility:hidden` attribute, and to set default fills and strokes once the SVGs have loaded, ahead of all other styling. These steps are needed because the illustrations arrive with `fill:none;stroke:none` on all elements. That default styling belongs to the SVG files in `@ebi-gene-expression-group/anatomogram`, the npm package of anatomical illustrations.